Stopping one agent and stopping all of them use the same event in Claude Managed Agents (beta) multiagent sessions. These Python SDK calls show both scopes:

```python
# one thread only
client.beta.sessions.events.send(
    session.id,
    events=[{"type": "user.interrupt", "session_thread_id": thread_id}],
)

# all non-archived threads, primary included
client.beta.sessions.events.send(
    session.id,
    events=[{"type": "user.interrupt"}],
)
```

The only difference is whether `user.interrupt` carries `session_thread_id`, the identifier of a thread (one agent's isolated event stream). Sessions with dynamic workflows enabled add a caveat: the effect on open runs and on the threads of those runs follows its own set of rules.